**My dataset's case names contain slashes, and the eval runner rewrites them for file paths. Which version goes in the train/test lists?**

Use the rewritten one. When hill-climbing a Claude-powered app against an eval, the split's case IDs are recorded in `_state.json` exactly as they appear in the `prompt_id` field of `baseline/results.jsonl`, the results of the unmodified app's run. A runner that sanitizes ids for file paths keys its rows on the sanitized form, so copy the values from the results file and not from your original dataset.

After that, leave the lists alone: the split is fixed once and never changed. The moment to re-draw is before round 1, if the baseline shows train and test means disagreeing beyond noise.